# The life cycle of a computer toolset object in TypeScript

An agent built on the computer toolset (beta) in Anthropic's TypeScript SDK passes through three stages: construction, the run, and shutdown.

**Construction.** The driver, the object that operates the desktop for Claude's computer use tool, extends `BetaAbstractComputerToolset20260801`. That class and the `BetaComputerToolsetOptions` type come from `@anthropic-ai/sdk/helpers/beta/toolsets`, and the subclass forwards its options through `super(options)`. One option is `confirm`, an approval callback. A driver with keyboard tools needs it: the `type` tool, whose TypeScript method is named `type_` and types `input.text` from a `BetaComputerTypeInput`, and the `key` tool, which receives a `BetaComputerKeyInput`, as well as `hold_key`. Without `confirm`, the constructor raises a configuration error unless `configs` turns those tools off.

**The run.** The instance goes into `tools`, and the tool runner drives the agentic loop. Here `MyDesktop` is the subclass, `display` is your desktop wrapper and `askUser` is your function that asks a person.

```typescript
const client = new Anthropic();
const desktop = new MyDesktop(display, {
  confirm: (ctx) => askUser(`Allow the "${ctx.member}" tool?`)
});
try {
  const runner = client.beta.messages.toolRunner({
    model: "claude-opus-5-6",
    max_tokens: 1024,
    tools: [desktop],
    messages: [{ role: "user", content: "Open the text editor and type hello." }]
  });
  for await (const message of runner) {
    console.log(message);
  }
} finally {
  await desktop.close();
}
```

This particular `confirm` puts every call before a person. Study the computer toolset's safety steps before pointing the driver at anything other than a throwaway machine.

**Shutdown.** The `finally` block calls `close()`, whose override has a fixed order:

```typescript
override async close(): Promise<void> {
  await super.close();
  await this.display.close();
}
```

The base class goes first so that no call is still using the desktop when the display connection ends.